A research brief from Anthropic's legal plugin opens with a 2-3 sentence executive summary and ends with Recommended Next Steps. Between them sit Background, Current State (the organization's present position as shown by available documents), Key Considerations, Internal Precedent and Gaps, which states what information is missing or which sources were unavailable. Those seven parts, starting with Summary, make up the Topic Brief template that the `/brief` skill in anthropics/knowledge-work-plugins uses for `/brief topic [query]`.